Putting `*` in a host name in the network allow list of anthropics/claude-agent-sdk-typescript causes an automated failure. So does deleting the allow list, leaving it empty, or changing it from this setting:

```yaml
mode: enforce
```

The allow list is the file `.github/egress-firewall.yaml`, and the workflow that fails under any of these four conditions is `.github/workflows/workflow-hardening.yml`, as the repository's CLAUDE.md explains.